**My Rust consumer for Claude Managed Agents only exits on `SessionStatusTerminated`. Is that the sole signal that a turn has finished?**

No, there are two. In the Rust SDK, where Managed Agents is a beta feature under `client.beta()`, a turn is over when the event stream yields `SessionStatusTerminated(_)`, or when it yields `SessionStatusIdle(idle)` with any stop reason other than `"requires_action"`. Add the idle arm, and keep the condition in it: an idle event whose stop reason is `"requires_action"` does not end the turn, so the loop has to keep reading.

```rust
use anthropic::types::beta::sessions::events::BetaManagedAgentsStreamSessionEvents as Event;

while let Some(event) = stream.try_next().await? {
    match event {
        Event::SessionStatusIdle(idle) => {
            if idle.stop_reason.kind() != "requires_action" {
                break;
            }
        }
        Event::SessionStatusTerminated(_) => break,
        _ => {}
    }
}
```